**In the terminal I prefix shell commands with `!`. Can I send `! claude mcp login "claude.ai Slack"` from the Claude app on my phone and re-authorize that way?**

No. In a Claude Code session that you control through Remote Control, a line beginning with `!` that you send from the mobile app or from claude.ai/code isn't executed in shell mode. It reaches Claude as an ordinary message. That means `claude mcp login`, the command that produces the authorization link for a claude.ai connector, can't be run from your phone or browser. Use a real terminal on the computer hosting the session, such as an SSH connection, and then open the printed link on whichever device you're using.